**Writing a little CLI on Claude Managed Agents. I want it to echo the agent's answer to the terminal and then exit instead of hanging. How?**

Branch on the event type. In the Python SDK (the feature is in beta), the agent's reply comes in `agent.message` events, and each one has a `content` list of blocks. Print the blocks whose type is `text`, and leave the loop on `session.status_idle`, which signals that the agent has stopped and is waiting for input:

```python
for event in stream:
    match event.type:
        case "agent.message":
            for block in event.content:
                if block.type == "text":
                    print(block.text, end="")
        case "session.status_idle":
            break
```

Here `stream` comes from `with client.beta.sessions.events.stream(session.id) as stream:`. Open it before you send your message, because it delivers only events emitted after it opens.